A backend developer at a ticketing startup has finished brainstorming a seat-reservation feature and feels ready to have it built. She worries that a wrong table layout will only become obvious once the code exists. Anthropic's Thariq Shihipar describes one more step in "A field guide to Claude Fable 5: Finding your unknowns" (July 6, 2026). When he thinks he is ready to implement, he tends to ask Claude to put together an implementation plan for him to review first. The plan concentrates on the parts that might be most likely to change, such as data models, type interfaces or UX flows. His reason is that this lets Claude surface things he might actually need to alter. For the developer, that means reviewing the proposed data model and the booking flow before any building starts.